A `tool_reference` block in the `content` of a running or late result is rejected by the Claude Messages API, even if no other block is there. The 400 error reads in part ``a `tool_result` that holds a `tool_reference` block``, and the reason is that a call returning these blocks accepts one result only. When the call's first result is at fault, wait for the tool to finish and send one final result containing nothing but the `tool_reference` blocks. Adding other content leads to the error `cannot be mixed with other content`.